The speed-to-lead skill in Anthropic's Small Business plugin gives Claude two rules about fitting a reply to its context. "Match their register" means mirroring how much the prospect wrote: a three-word inquiry gets a short reply, and a detailed one gets a fuller answer. "Never reply under a human's response" means Claude checks the thread first, so it does not add a reply where a person has already answered.